Production Constraints are one of the two components of the Production Lens, a method for analyzing creative work in Claude Academy's AI Fluency for Creative Work course. The term refers to the baseline costs of making creative work. There are three such constraints: Time, Effort and Resources. One goal of the lesson is that learners can break the costs of their own work into these three categories.